**Telling a resumable pause from a plain `max_tokens` stop**

*I expected a new stop reason for Resumable Messages, but my Claude API response still says `max_tokens`. How do I know it paused?*

When a turn pauses at its output limit under the Resumable Messages beta, `stop_reason` stays `max_tokens`. The signal is in `stop_details.resumption`, which has the type `available` and holds the resumption token that continues the turn. The output is also split in two. Blocks that Claude finished, such as a complete thinking block, are in `content`. The unfinished part is in `incomplete_content`, for example as an `incomplete_text` item, which you don't send back. Check for the token each time, since a short response might not get one.